Someone who wants to search scientific papers and analyze them from within Claude can find a plugin for that job on the Claude marketplace. It is called Elicit, and its listing sits at claude.com/marketplace/plugins/elicit. The page carries an option labelled "Add to Claude" for adding the plugin.